Windsor.ai for Local Business is a plugin listed in the Claude marketplace. Its listing describes it as a way to run the online presence of a local business from Claude, working through Windsor.ai. The same plugin also serves agencies, because it can cover every location that an agency manages rather than only a single business. Much of its work centers on Google Business Profile, including reports, review replies and local posts.